Authorization server issuer identification (RFC 9207) is one of the standards that Claude Platform OAuth, a beta service, implements. In practice it means that every redirect to your app includes an `iss` parameter. Error redirects are covered too: `auth.claude.com` puts `iss` in the query string of your redirect URI alongside `error`, `error_description`, and `state`.